# Design note: where state and plans live for the Anthropic Terraform provider

This note sets out how a pipeline that runs the Anthropic Terraform provider should handle two kinds of files: state, which is Terraform's record of managed objects, and saved plans, which capture a proposed set of changes.

## State backend

State belongs in a remote backend with five properties: encryption, versioning, access logging, access control and locking. Read access goes only to the pipeline that applies the configuration. Any of these setups is a suitable example:

* S3 with a KMS key and least-privilege IAM
* GCS with a customer-managed key
* HCP Terraform

## Version control and CI

No `.tfstate` file is ever committed. Saved plans are handled as secrets, and the same goes for any state or plan artifact that a CI job produces.

## Variables that carry secrets

Some resources take secrets through write-only arguments, whose names end in `_wo`. Vault credentials and a deployment's GitHub repository have them. The input variable that feeds such an argument needs its own protection, because a saved plan stores the value of each variable that isn't ephemeral. Declare those variables like this:

```hcl
variable "credential_secret" {
  ephemeral = true
}
```

Without `ephemeral = true`, the secret supplied through that variable would be recorded in the plan file. HashiCorp's "Manage sensitive data" guide covers the remaining practices.